**Reviewability as a sizing rule, and its limit**

Reviewability, the number of cases a person will actually read, is one guide to sizing an eval for a Claude-powered application. It stops being sufficient once hill-climbing (iterating on the app against the eval score) is planned. A set can be comfortable to read and still too noisy to reveal progress. The added check puts two numbers side by side: the eval's noise floor, about `1/sqrt(n·reps)` for a pass-rate over n cases and reps repetitions, and the improvement the developer would act on.